`ANTHROPIC_API_KEY` wins over `ANTHROPIC_AUTH_TOKEN` in Claude API SDK clients for API version `2026-10-21` when both variables are set and the code passes no credential. This affects programs that used to strip `X-Api-Key` from a request so that only the authentication token went out. That stripping code should be deleted. Rewriting it to strip `Authorization` would discard the token itself, because the token travels in that header. After the deletion, confirm that the one credential the client holds is the token and not the key.